**Mine opens in a browser tab. That means it's the web version, the current one, doesn't it?**

Not necessarily, because the old Claude Science desktop app could open in a browser too. Look at the address bar. An address on your own computer that starts with `http://localhost` means you are looking at the old Claude Science desktop app, the standalone product that has closed. If the address is claude.ai, you are using the current Claude Science, which is part of Claude and adds tools for scientific research to your chats. Both versions display the name Claude Science, so when it opens in a browser the address is a better clue than the title.